# Glossary: the vocabulary of workload authorization grants

These terms describe workload authorization grants, a beta feature of Claude Managed Agents on the Claude API that an organization gets by request.

**Workload authorization grants (WAG).** A part of agent identity that lets an agent reach an OAuth-protected MCP server as itself instead of as the developer. No token or secret has to be created, stored, or rotated on your side. The design is based on the Workload Authorization Grant draft specification, listed on the IETF datatracker as draft-carleton-workload-authz-grant.

**`wag` credential.** The vault entry, with `type` set to `wag`, that you set up once. From then on, Anthropic obtains an access token whenever an agent needs one.

**Grant.** A short-lived JSON Web Token (JWT) that names the agent and your organization. Anthropic signs it when a session calls the MCP server.

**Authorization server.** The service on the MCP server's side that receives the grant from Anthropic and returns an access token.

**Access token.** What Anthropic gets in exchange for the grant and presents when it calls the MCP server.

**Issuer.** A URL shaped like `https://identity.anthropic.com/issuers/iss_abcdefghijklmnopqrstuv`, returned in the `auth` object when you create a credential. It stands for your organization in every grant, and all of your `wag` credentials have the same one. A browser won't open it. You register the complete URL with the authorization server and give your agents access there.

**`scope`.** An optional field listing the OAuth scopes to ask for, separated by spaces, for example `tickets:read`. The authorization server decides what is granted. With the field omitted, it falls back to its default scope or refuses the request.

**`aud_tenant`.** An optional field holding your account's identifier on the authorization server, for example `acme-prod`. Set it when the server requires one, which is typical if you have several accounts there. The response shows `null` when it is unset.